**Was Postman's choice of Claude purely about coding quality?**

No, trust and fit also decided it. Anthropic's case study on Postman says that Anthropic's approach to information usage and organizational governance matched what Postman's customers expect. Postman's products are often introduced by individual developers and then expand to enterprise-wide deployment, which brings large companies into the conversation. Postman CEO Abhinav Asthana put it like this: "The fact that Claude is available through Amazon Bedrock and that Anthropic has a mature enterprise governance story matters a lot when we're talking to Fortune 500 teams." Coding performance mattered as well, since Postman's evaluation found Claude Opus 4.6 the best-performing model for development and coding tasks.